**Q: Half our staff will never dig through settings menus. As we move from Claude Enterprise to Claude Desktop on our cloud account, can the app nudge them to bring their old chats over?**

Yes. Claude Desktop on 3P (the desktop app configured to use a third-party inference provider) has an import prompt. It prompts users to import their history when they start a new chat or task, so they don't have to find the setting themselves.

Admins control it with `bannerBehavior` under `claudeAiImport`. The accepted values are `off`, `detect`, and `show`. The default is `off`, so users see no prompt until an admin changes the value.